A site-audit agent crawls a client's web pages, keeps the user posted along the way, and finishes with a short list of broken links. The developer expected reasoning tokens plus the final list to equal the output total, but a gap remained after every run.

Progress updates explain the gap. In a Claude API response, `usage.output_tokens` is the billed output, and `usage.output_tokens_details.thinking_tokens` is the part that went to thinking, Claude's reasoning. Progress updates are counted in the first number at their full length and are not included in the second. An audit that produces many of them has output that is neither thinking nor the final list.

One more item belongs in the developer's accounting notes. While thinking is active, the Claude API adds a system prompt that supports thinking, which is text that the developer didn't write.